# Briefing: The Legistry Connector for Claude

**What it is.** Legistry is a connector listed in the Claude marketplace. It covers company formation, bookkeeping and annual financial statements for two German company forms, the GmbH and the UG. The listing, which is written in German, sums up the scope as "Gründung, Buchführung und Jahresabschluss für GmbH und UG". The tasks it names first are looking up bookings and receipts, writing invoices, and preparing filings for the Finanzamt (tax office) and the Gewerbeamt (trade office).

**Who it serves.** By its own description, Legistry handles formation, bookkeeping and taxes for Kapitalgesellschaften, meaning corporations, in Germany.

**What a user needs first.** The connector has one stated prerequisite: an account at Legistry that contains at least one company.

**Whose data Claude reaches.** Once connected, Claude works with the data that the user's GmbH or UG holds in Legistry. According to the listing, two limits apply:

- Claude acts with the user's own permissions.
- Claude works only on the companies to which that user has access.

**When Claude asks.** The listing separates tools that read from tools that change something. Claude calls read-only tools without checking back. Before every change it asks the user for permission, and the listing gives two examples of such changes: issuing an invoice and sending a signature link. A question about an existing booking is therefore answered without a prompt, while a request to issue an invoice waits for the user's approval.